**What key-related failure modes should I plan for?**

Listing the ways our Claude Platform workspace could lose its encryption key, and how fast we'd feel it.

**Answer:** Plan for two events. Your customer-managed key (CMEK), the key you hold in your own key management service, can be revoked or disabled, or that service can become unreachable. The timing is similar in both: requests can keep succeeding for up to an hour, and after that, requests to the workspace fail. For a revoked or disabled key, that pattern applies if the key has taken effect, which can take up to a day on a workspace that was already serving traffic when you attached it. CMEK is available through Enterprise Frontier Safeguards (beta) or Enterprise Data Controls.